The Python SDK's `analytics.cost.list` method, called with `actor_types=["user_actor"]` and `group_by=["actor"]` as shown below, returns a single Usage and Cost Analytics API row for each Claude Enterprise member. By default the rows are ordered with the highest spend first. Three fields describe the member and the spend: `group.actor.user_id`, `group.actor.email_address` and `cost.amount`. The last of these is expressed in minor units, such as cents, of the currency named in that row's `cost.currency`.

```python
import anthropic

client = anthropic.Anthropic()

cost_rows = client.beta.organization.analytics.cost.list(
    starting_at="2026-06-01T00:00:00Z",
    actor_types=["user_actor"],
    group_by=["actor"],
    limit=1000,
)
```